On a laptop she hasn't updated in months, Mei wants to score how well her data-cleaning plugin for Claude Code handles typical requests. Before trying, she wants to know whether her install and her folder qualify.

The command she needs, `claude plugin eval`, runs a plugin against test cases and scores the results. It requires Claude Code v2.1.269 or later. She checks her version and upgrades if it is older:

```bash
claude --version
claude update
```

The command also needs something it recognizes as a plugin. That means either a plugin directory with a manifest, at `plugin.json` or at `.claude-plugin/plugin.json`, or a skills-directory plugin. Beyond those, git must be 2.31 or later if it is installed, and the runs use the same authentication and model provider as her normal Claude Code sessions.